**400 Bad Request in Zoom user provisioning**

400 Bad Request appears in the common errors table of the Zoom plugin's "User and Meeting Creation Chain" guide, in the anthropics/knowledge-work-plugins repository. The guide attributes it to invalid user data. Its fix is to check the email format and the required fields. The same guide also advises validating input early, including the email format, before any call is made to the Zoom REST API.